**My config converter fills missing keys with `null`. Is that a problem for Claude Tag?**

*Q: Our tool turns YAML into request bodies for Claude's Slack settings, and any key we skip goes out as `null`. Same as not sending it, right?*

No, the two have different effects. In the Claude Tag API (beta, Claude Enterprise organizations only), an omitted setting keeps its value. A setting sent as `null` is cleared, so the Slack channel or workspace inherits it again.

Your converter could therefore widen where Claude answers. Clearing a stored `false` can turn Claude on. The guest policy decides what Claude does while a Slack guest is present, and clearing a policy of `restrict` can let Claude answer with a guest in the channel. Make the tool drop skipped keys, and send `null` only on purpose.